**`Anthropic::ArrayOf` in the Anthropic Ruby SDK**

`Anthropic::ArrayOf` declares an array field inside an `Anthropic::BaseModel` class, the kind of class that defines the format for Claude's structured outputs. The nested model goes in square brackets, as in `Anthropic::ArrayOf[FamousNumber]`. The field declaration can also carry `min_length` and `max_length`. Here the `numbers` field is a required array of `FamousNumber` models with a minimum length of 3 and a maximum length of 5.

```ruby
class FamousNumber < Anthropic::BaseModel
  required :value, Float
end

class Output < Anthropic::BaseModel
  required :numbers, Anthropic::ArrayOf[FamousNumber], min_length: 3, max_length: 5
end
```